Someone writing a prompt for Claude might paste an entire document, attach every message from a thread, and gather whatever background is available, expecting the extra material to improve the reply. That expectation does not always hold for AI models, because added context can make the result worse. The name for this effect is context degradation. Students who have crammed for an exam know the human version: only so much fits in mind at once, and the middle portion is usually what slips away first.